**How do I know the invite deletion worked?**

*Just ran my first delete against a pending organization invite on the Claude API. I was half expecting a 204. What does success actually look like?*

Success is HTTP 200 with a JSON body. The Claude API's Delete Invite endpoint, `DELETE /v1/organizations/invites/{invite_id}` (a beta organization endpoint), responds with something like:

```json
{
  "id": "invite_015gWxCN9Hfg2QhZwTK7Mdeu",
  "invite_id": "invite_015gWxCN9Hfg2QhZwTK7Mdeu",
  "type": "invite_deleted"
}
```

Here `type` is the deleted object type and always reads `"invite_deleted"`, while `invite_id` gives the invite's ID. The `id` field repeats the same value but is deprecated, so log or check `invite_id` instead.